**An on/off flag is not enough for key status**

Hannah's inventory tool at a university lab stores each API key's state as a simple true or false. She wonders whether that covers everything the Claude API can report, and which value she should expect after switching a key off. Her first guess is the word "disabled".

The Claude API describes a key with a `BetaAPIKey` object, which the beta Disable API Key endpoint (`POST /v1/organizations/api_keys/{api_key_id}/disable`) returns. Its `status` field takes one of four values:

- `"active"`
- `"archived"`
- `"expired"`
- `"inactive"`

There is no `"disabled"` value. A disabled key has the status `"inactive"`, and requests that use it are refused until it is enabled again. Hannah replaces her boolean column with a four-value field, so that a key turned off on purpose no longer looks the same as an expired or archived one.